A user who wants developer handoff specs can start from a Figma URL, a written description or a screenshot. A Figma URL is the case in which Claude is instructed to pull the design from Figma, and otherwise the instruction is to rely on the description or screenshot supplied. The URL or description is typed after the slash command, in the place of `$ARGUMENTS`:

```
/design-handoff $ARGUMENTS
```

This command runs the `design-handoff` skill from the design plugin in Anthropic's anthropics/knowledge-work-plugins repository on GitHub.